Discounted cash flow (DCF) results appear twice in an initiating-coverage report, as a sensitivity heatmap (chart_28) and a valuation waterfall (chart_29). Comparable companies also appear twice, in a trading comps scatter plot (chart_30) and a peer multiples comparison (chart_31). A valuation football field (chart_32), price target scenarios (chart_33) and historical valuation multiples (chart_34) bring the count to seven. This is the Valuation group of required charts in the initiating-coverage skill from anthropics/financial-services.